**How often will Claude Code finish its step after the five-hour limit?**

*On Monday Claude Code finished its step after I hit the five-hour limit, but on Wednesday it didn't. I'm on Pro. Would Max or Ultra behave differently?*

What you saw on Monday is the wrap-up allowance, a small, capped extension that lets Claude Code complete an in-progress step at the five-hour session limit. Pro gets it up to once per weekly usage period, which fits your week. On Max it can apply each time you reach a five-hour session limit, within your weekly limit. Verified Ultra accounts have no five-hour limit, so it doesn't apply to them. An Ultra account with a temporary limit gets it as on Max until that limit is removed. The allowance is rolling out gradually.